**Our production workspace has a customer-managed encryption key, but the default workspace doesn't. Are our organization webhook endpoints encrypted with that key?**

No, because the default workspace is the one that counts. Anthropic stores the endpoints for organization webhooks (a Claude API beta) in your organization's default workspace, so your key applies to them when that workspace uses it. If the default workspace does use a customer-managed encryption key, Anthropic encrypts three values with it: the endpoint's `name`, its `description`, and its signing secret, which you use to verify deliveries. Other fields, `url` among them, aren't encrypted with your key. For endpoints created before the key took effect, each value stays under Anthropic's key until a request encrypts it.